`VIDEO_SDK_SESSION_NAME` and `VIDEO_SDK_USER_NAME` are the two variables marked "Runtime" in the table of the macOS Video SDK reference of the partner-built Zoom plugin, found in the GitHub repository anthropics/knowledge-work-plugins. The first, `VIDEO_SDK_SESSION_NAME`, is the session/topic identifier and is generated by the app's workflow. The second, `VIDEO_SDK_USER_NAME`, is the display name in the session and is taken from the application's user profile.